**Worked Example: A Search Request and Its Reply Format in the Email-Agent Demo**

Suppose a user of Anthropic's email-agent demo, from the anthropics/claude-agent-sdk-demos repository, types "Find all invoices from Q4". The demo's `email-agent/agent/CLAUDE.MD` lists this as a sample request for the inbox-searcher subagent, next to "Show me emails from my boss last month", "Search for emails about the project deadline" and "Find all unread emails with attachments". The file's three best practices cover the steps.

1. **Choose the right agent.** Each agent is optimized for specific tasks, and this request suits inbox-searcher.
2. **Provide context.** The agent gives inbox-searcher clear instructions about what it is looking for, here invoices from Q4.
3. **Format output properly.** The reply uses markdown and email ID references for clarity.

CLAUDE.MD shows the reply's shape with this sample template:

```markdown
Found 3 matching emails:

- **Quarterly Report Q4** from finance@company.com [email:<d0c43898-d632-3779-b1d1-a2ac8f72d428@company.com>]
  *Sent: 2024-01-15 10:30 AM* | 📎 Has attachments

- **Invoice #2024-001** from billing@vendor.com [email:<f8e91234-a876-4321-b098-c3d2e1f09876@vendor.com>]
  *Sent: 2024-01-14 3:45 PM* | 📎 Has attachments
```

The first line counts the matches. Each bullet then carries the subject in bold, the sender's address and the email reference. Below that come the sent date and time in italics and a paperclip note reading "Has attachments".

The reference follows the pattern `[email:MESSAGE_ID]`, which the agent is told to use because the demo's UI makes it clickable. The message ID keeps its angle brackets, as in the file's made-up example `[email:<abc123@example.com>]`.